# Python exercise: a lookup table for Claude inference profile IDs on Bedrock

**Task.** Write a helper that returns the string to pass as the model on Amazon Bedrock's `bedrock-runtime` endpoint. That string is an inference profile ID: prefix, period, base model ID, as in `global.anthropic.claude-opus-5-6` for Claude Opus 5.6.

**Solution.**

```python
BASE_IDS = {
    "Fable 5.2": "anthropic.claude-fable-5-2",
    "Sonnet 4.6": "anthropic.claude-sonnet-4-6",
    "Opus 4.6": "anthropic.claude-opus-4-6-v1",
    "Haiku 4.5": "anthropic.claude-haiku-4-5-20251001-v1:0",
    "Opus 4.5": "anthropic.claude-opus-4-5-20251101-v1:0",      # deprecated
    "Opus 4.1": "anthropic.claude-opus-4-1-20250805-v1:0",      # deprecated
    "Sonnet 4.5": "anthropic.claude-sonnet-4-5-20250929-v1:0",  # deprecated
}

def profile_id(name):
    prefix = "us" if name == "Opus 4.1" else "global"
    return f"{prefix}.{BASE_IDS[name]}"
```

**Why store the IDs instead of generating them?** The template `anthropic.claude-{family}-{version}` produces most base IDs, including those of Claude Fable 5.2 and Claude Sonnet 4.6. It misses five. Claude Opus 4.6 ends in `-v1`, and the four dated entries end in a date and `-v1:0`.

**Why the special case?** In Anthropic's table, `global` is listed for every Claude model except the deprecated Claude Opus 4.1, which takes only `us`. Since every model in the table takes `us`, a helper that always chose it would need no branch.

**Why not return the base ID alone?** Most AWS regions answer an unprefixed ID with an HTTP 400 error saying that invocation with on-demand throughput isn't supported and asking for an inference profile's ID or ARN.

**Extension.** Return the full ARN, which Bedrock also accepts: `arn:aws:bedrock:{region}:{account-id}:inference-profile/{inference-profile-id}`.